**`ANTHROPIC_PROFILE` in Claude Code**

`ANTHROPIC_PROFILE` tells Claude Code which Anthropic profile to authenticate with, by name. Such a profile can be one created by the `ant auth login` command or one created by signing in to a Console account without an API key. A related variable, `ANTHROPIC_CONFIG_DIR`, overrides the path of the Anthropic configuration directory that contains the profiles. The profile name in the example is a placeholder.

```bash
export ANTHROPIC_PROFILE="your-profile-name"
claude
```